At a game studio, a tools programmer has noticed that each team feeds its AI helpers different background information, with uneven results. He wonders how a large company makes sure that the information reaching its models, known as context, is good. The description of the claude.com webinar "Scaling AI Agent Development at Netflix: Production Insights with Claude Sonnet 4.5" speaks to this question. According to that description, Netflix's internal AI infrastructure strategy delivers quality context through three means: centralized infrastructure, configuration management and rigorous evaluation frameworks. The description names these three and promises that viewers will learn how the strategy works. To get that detail, the programmer can watch the on-demand session, in which Netflix engineering leaders and Anthropic's Applied AI team present the approach used for Netflix's 3,000+ developers.